**Decision guide: which Zoom test accounts to use**

The testing guide in the Zoom plugin for Claude, part of the partner-built folder of Anthropic's knowledge-work-plugins repository, offers three ways to get accounts for testing a Zoom integration. The conditions attached to each one settle most of the choice.

*When you are starting out.* Use your own Zoom account and set up test meetings manually. The guide says the free tier handles basic API testing. If the work moves to SDK testing, the account has to be Pro.

*When your company is a Zoom ISV partner.* ISV partners can ask for a Zoom Developer Sandbox by contacting the Zoom partnership team. The sandbox is an isolated test environment and comes with multiple test users.

*When you have an admin account and want users created by code.* Send a POST to the Zoom users endpoint with a bearer access token. This route requires an admin account. A `type` of 1 produces a Basic user:

```javascript
const response = await axios.post(
  'https://api.zoom.us/v2/users',
  {
    action: 'create',
    user_info: {
      email: 'testuser+1@yourcompany.com',  // Use + alias
      type: 1,  // Basic user
      first_name: 'Test',
      last_name: 'User'
    }
  },
  { headers: { 'Authorization': `Bearer ${accessToken}` }}
);
```

The address in that request follows a tip from the guide. Plus-sign aliases such as `testuser+1@company.com` and `testuser+2@company.com` give each test user a different address while all of their mail routes to a single inbox.